**Trying to freeze a project's code**

A program office administrator at a manufacturer finds that someone switched a Claude project to a different charge code. She wants to fix the code in place permanently.

Project tags on Claude Enterprise can't be locked. Anyone who can edit a project can change its tags and can clear one unless it's required. The closest control is setting Projects to "Required" on the tag, which makes users set a value on new projects.

That setting has limits. It applies only to new projects created on the web, so existing projects aren't affected. On the web, a required tag's value can be changed but not removed, so the switch she saw would still be possible. The Admin API, which is in beta, can still remove a required tag.